**Q: I've got the zip file from my old computer sitting on the new one. What do I click now?**

In Claude Desktop on the new computer, open **Settings > Import & export**, select **Import**, then **Choose file**. Pick the zip file, select **Continue**, and select **Import**. Claude Desktop then asks whether the file is your own export; if you made it yourself, select **Import as my own**. The dialog reports what came over when it finishes, and you select **Done**.

On Claude for Government, your organization must allow the move, and both computers need Claude Desktop 6.6395.0 or later, the same operating system, and sign-in to the same tenant (your agency's deployment). If you use Code, copy and trust your working folders before importing.